**Q: I paused a project for a week in Claude Desktop on 3P. What happens to the scheduled tasks in it, especially a one-off that I had set for last Tuesday?**

In Claude Desktop on third-party (3P) 20.3155.0 or later, you can pause a project that has a project chat. Its scheduled tasks then don't run until you resume the project, and each task's **History** says that the project was paused.

Whether your one-off runs depends on how overdue it is. When you resume the project, a one-time task that was due more than a day earlier is turned off and doesn't run. If last Tuesday is more than a day before you resume, that task won't run.